Kenji manages a small bakery and wants his inventory tool to show up in Claude's business snapshots. His brother, a developer, asks whether that means someone will write custom code against the tool's API.

It doesn't, according to the business-pulse skill in Anthropic's small-business plugin. Business-pulse makes the snapshots, and for a tool that isn't connected or listed it has Claude offer the `build-connector` skill. As business-pulse describes it, `build-connector` works in a fixed order:

1. It checks the connector directory first.
2. Otherwise, it connects the tool through Zapier.

It never hand-builds against a raw API. For Kenji, the first step is a directory check for the inventory tool, and Zapier is the route if the directory doesn't have it. After that, the tool works in business-pulse as an optional connector under the same approval gates.